**Where does the interleaved thinking beta go on Amazon Bedrock's `bedrock-runtime`? And will other platforms error if the model can't use it?**

On `bedrock-runtime`, the beta that lets extended thinking continue between tool calls goes in the request body, inside the `anthropic_beta` array:

```json
"anthropic_beta": ["interleaved-thinking-2025-05-14"]
```

For your second question, five platforms accept `interleaved-thinking-2025-05-14` on any model and ignore it where it has no effect: the Claude API, Amazon Bedrock (`bedrock-mantle`), Claude Platform on AWS, Claude Models on Google Cloud (Anthropic managed) and Claude Models on Google Cloud (Google managed). Sending it there with Claude Opus 4.6, where only adaptive thinking interleaves, causes no error and changes nothing.